Nadia is building a Claude Code plugin that sends notifications to a URL each user chooses. She writes the hook command as `./scripts/notify.sh ${user_config.webhook_url}`, and the hook refuses to start. She is puzzled because she hasn't entered any URL yet.

`${user_config.KEY}` is a reference to a plugin option. Claude Code v2.1.207 and later refuses to start a plugin hook, a monitor, or an MCP `headersHelper` command that contains such a reference when the substituted string would be passed to a shell. A configured value containing `$(...)`, backticks, or `;` would run as code there. The check looks at the command template, which is why the error appears with no value configured.

For her hook, Nadia can add an `args` array so it runs in exec form with no shell in between, or read `$CLAUDE_PLUGIN_OPTION_<KEY>` inside the script.